Deel's plugin in the Claude marketplace includes tools for workflows and for analytics. The workflow tools are `add_workflow_trigger` and `add_workflow_actions`. The analytics tools are `create_analytics_tile` and `get_analytics_metadata_by_entity_name`. The plugin connects Claude to a user's Deel account, and its listing says that Deel brings people data and workflows directly into Claude.